Roughly 50% more features in the first half of the year was the shipping plan of a payments engineering team working with Claude. On that team, early-career engineers had gained far more independence while seniors devoted more time to architecture. Its CTO, Fabio Rapposelli, described a shift toward the engineer becoming "an engineering manager of agents." Anthropic's case study reported these outcomes for Satispay.